**After the version bump: one thing to rerun, one to leave**

Raising the `anthropic` Python SDK requirement to 1.x is followed by a fresh lock. A uv project runs `uv lock`, a Poetry project `poetry lock`, a Pipenv project `pipenv lock`, and a project with compiled requirements runs `pip-compile`. The point is to use the project's own tool. The names in square brackets on the requirement line need no change at all, since 1.x retains the extras `anthropic[bedrock]`, `anthropic[vertex]` and `anthropic[aiohttp]`.